During code review, Amara noticed that a teammate's request for testing the organization's encryption key carried a dated header, while an older script sent none. She asked whether one of them was broken.

Neither is wrong. The Claude API's Validate External Key endpoint, which checks an external key config against the customer's KMS (key management service), accepts `anthropic-version` as an optional string header. A request may leave it out. Anthropic's example requests for this endpoint do include it, with the value `2026-10-21`:

```bash
curl https://api.anthropic.com/v1/organizations/external_keys/$EXTERNAL_KEY_ID/validate \
    -X POST \
    -H 'Content-Length: 0' \
    -H 'anthropic-version: 2026-10-21' \
    -H "Authorization: Bearer $ANTHROPIC_API_KEY"
```

Amara's team decided to follow the examples and send `anthropic-version: 2026-10-21` from both scripts, so that the two requests match.